**Q: My understanding is that if an AI tool isn't a medical device, Anthropic's life sciences guide says you can leave the FDA out of your governance planning. Is that right?**

No, the guide advises the opposite. Anthropic's Enterprise AI Transformation Guide for Life Sciences says that AI meeting the definition of a medical device, including software as a medical device (SaMD), requires FDA clearance or approval before deployment. That requirement depends on meeting the device definition, and an organization's first AI applications may not meet it. Even in that case, the guide recommends planning governance with future FDA oversight in mind rather than waiting until an application qualifies as a device.